# Getting a former member's Claude Enterprise data deleted

Requests to delete the data of someone who is no longer in a Claude Enterprise organization go to Anthropic Support. A request is needed because the account and its data both survive the step that took the person out, even though their access stopped at once. That step, part of winding down after migrating to Claude Desktop on a third-party provider, is removing users.